**Laying out AWS files for SSH sessions in Claude Desktop on 3P**

*I was going to symlink my AWS config into the folder Claude Desktop reads on the SSH host, and keep my `credential_process` script in my home directory. Any problem with that?*

Change both parts of that plan. For the folder set by `inferenceBedrockAwsDir` ("AWS config directory"), from which Code sessions over SSH in Claude Desktop on 3P read the AWS config/credentials files, use regular files instead of links. Put those files in a folder of their own.

The `credential_process` program should be kept in a location where the user cannot write. If you can write to the place where your script sits, move the script somewhere that you can't.